One empty working directory per problem, holding a single run at a time, is the starting point. There the user launches Claude Code, for example with `claude --model claude-opus-5-5 --effort high`, and enters a skill name followed by the complete problem statement or the path of a file containing it. Files appear under `./math-proof-run/` for `/math-proof:siege` and under `./math-proof-solo/` for `/math-proof:solo`, and the location of `proof.md` is reported at the end. Both skills belong to Anthropic's math-proof plugin.